Four quadrants divide the one-page company slide known as a strip profile. Bullets fill the upper row, with Company Overview on the left and Business & Positioning on the right. In the lower row, a Key Financials table sits on the left, and the right-hand quadrant is the one with alternatives, showing a stock chart plus shareholders or else recent news. This arrangement is prescribed by `/one-pager`, a command in the Investment Banking plugin of Anthropic's anthropics/financial-services repository.